**Measuring what a plugin adds over no plugin**

*My Claude Code plugin passes its evals, but maybe Claude would pass them without it too. Is there a way to test both and compare?*

Yes, the `--ablation <mode>` option of `claude plugin eval` controls whether each case also runs without the plugin, which measures what the plugin adds. Each side of the comparison is called an arm.

- `with-without` adds the no-plugin baseline alongside the with-plugin runs.
- `none` runs one arm only.

```bash
claude plugin eval . --ablation with-without
```

When you omit the option, the mode is decided per case instead of being fixed for the whole suite. Pass `--ablation none` when you don't need the comparison and want to keep costs predictable.